A deposition outline organized around a case theory needs that theory first: the theory itself, the pivot fact on which the case turns, and the key facts on each side. It also needs to know which eDiscovery platform holds the witness's documents. In Anthropic's claude-for-legal repository, the litigation-legal plugin keeps this information in `~/.claude/plugins/config/claude-for-legal/litigation-legal/CLAUDE.md`, and the `deposition-prep` skill directs Claude to read that file as its context-loading step.